When a date range has more time buckets than one response holds, the legacy Claude Enterprise token usage report at `GET /v1/organizations/analytics/usage_report` is read in several requests. A response supplies an opaque cursor in its `next_page` field, and the following request sends that cursor back. The query parameter that carries it is named `page`, and it takes the cursor string, not a page number. Below, `CURSOR` marks where the earlier `next_page` value goes.

```http
GET /v1/organizations/analytics/usage_report?starting_at=2026-03-01T00:00:00Z&bucket_width=1m&page=CURSOR
```